Preparing the browser to join a Zoom meeting takes two preload calls and one initialization call in the REST API + Meeting SDK example (Pattern 3) of the partner-built Zoom plugin from anthropics/knowledge-work-plugins. The preload calls are `ZoomMtg.preLoadWasm()` and `ZoomMtg.prepareWebSDK()`. Initialization follows through `ZoomMtg.init()` with the three options shown here. All of these methods belong to `ZoomMtg`, imported from the `@zoom/meetingsdk` package.

```javascript
leaveUrl: window.location.origin,
patchJsMedia: true,
leaveOnPageUnload: true,
```